**Q: Does `Remote session not found.` always mean somebody deleted the session? Our alerting assumes so.**

That assumption misses cases. For remote sessions, which run in the cloud, the Compliance API endpoint `GET /v1/compliance/apps/sessions/remote/{session_id}/messages` returns this 404 `not_found_error` message in three situations:

- The `cse_...` session doesn't exist or has been deleted.
- It belongs to an organization that your key cannot read.
- Its `status` is still `pending`. A pending session has no transcript yet, so the endpoint returns 404 until the session starts.

An alert that reads every such 404 as a deletion will misfire on pending sessions and on sessions outside your key's organizations. Check the session's `status` in `GET /v1/compliance/apps/sessions/remote` before alerting.